`evaluated_permission` can appear on `BetaManagedAgentsAgentCustomToolUseEvent`, the event emitted when the agent calls a custom tool in Claude Managed Agents on Amazon Bedrock (beta). When it is present, the client acts at once and does not wait for `session.status_idle`. With `allow`, it runs the tool and sends `user.custom_tool_result`. With `ask`, it sends `user.tool_confirmation`. With `deny`, it leaves the tool unrun. An idle event for the call may come much later or never, because the session stays `running` while other work remains.